# Review of a team's Claude Code onboarding notes

A teammate proposed these plugin setup steps for new hires. A marketplace, in Claude Code, is a catalog of plugins.

```
# in a Claude Code session
/plugin marketplace add anthropics/claude-code
/plugin install commit-commands@claude-code-plugins

# in the shell, after installing a replacement for our project-scope community plugin
claude plugin disable <plugin>@claude-community
```

**Comment 1: drop the first line.** The `claude-code-plugins` marketplace in `anthropics/claude-code` is deprecated, so any step that adds it should be skipped. New plugins come from the shell command `claude plugin install <plugin>@claude-plugins-official`.

**Comment 2: change the name after `@`.** Anthropic's official marketplace is `claude-plugins-official`, kept in the `anthropics/claude-plugins-official` GitHub repository. Inside a session, the marketplace name follows the plugin name and an `@`.

**Comment 3: consider the scope on the disable command.** Disabling the copy from the deprecated `claude-community` marketplace is correct, because it lets the next session load the replacement. This plugin is installed at project scope, though, so a person who wants to disable it for themselves alone should run the command in the project with `--scope local`.

**Comment 4: optional additions.** Anthropic publishes topic-specific marketplaces such as `anthropics/skills` and `anthropics/knowledge-work-plugins`. These are valid targets for `/plugin marketplace add <owner>/<repo>`.

Revised steps:

```
# in a Claude Code session
/plugin install commit-commands@claude-plugins-official
/plugin marketplace add anthropics/skills

# in the shell, from the project
claude plugin disable <plugin>@claude-community --scope local
```